**What becomes of a 10,000-token thinking budget**

Someone whose Claude API request carried `"budget_tokens": 10000` under extended thinking may look for the matching level when moving to adaptive thinking. Converting the number is the wrong approach. The better evidence comes from testing: begin at the recommended effort level for the target model, run the application's own evaluations at different levels, and compare the outcomes. The chosen level then goes into `output_config.effort`, the depth control for adaptive thinking.